**Why would Dun & Bradstreet data matter to an AI agent running in Claude?**

Dun & Bradstreet's argument is that "enterprise AI only works when it can verify who it is acting on." The company calls its Commercial Graph and D-U-N-S® Number the global standard for business identity and relationships, relied on by the world's largest financial institutions for decisions from underwriting to customer acquisition. Bringing them into environments like Anthropic's Claude, it says, ensures AI systems and agents operate on verifiable data, understand real-world connections, and deliver the deterministic, auditable outcomes that financial workflows require. In the same statement, on Anthropic's Claude for financial services page, Dun & Bradstreet said its own team members use Claude in their workflows.